About one hour is how long the link to a file returned by a Claude connector should keep working, and it should answer repeated `GET` requests where the storage allows that. During this period the file has to stay unchanged. An export that is still being generated can't be offered yet, because a tool may list a file only once it can be fetched. These rules apply to each `url` in the `downloads` array of the experimental MCP files extension.